Before connecting the company mailbox and the business system, an IT administrator at a make-to-order plant wants to know whether the quoting assistant could email a buyer on its own or change records.

Under the customer-inquiry-intake skill in Claude for Manufacturing, nothing goes to the customer from the skill. Claude drafts the open questions about an RFQ as sendable text, and the estimator sends them. The skill names that act of sending as the first approval gate of Chain 1, and the estimator's confirmation of the bid/no-bid is the second.

The connections follow the same rule. Microsoft 365 is read-only by default, and no mail is sent on anyone's behalf. Nothing is written back to the ERP. In practice the estimator reads the drafted email in the reply and sends it personally.